Why can a new Claude Managed Agents session be handed a message but not a tool result? At creation no agent turn exists, so `user.tool_result`, `user.custom_tool_result` and `user.tool_confirmation` are refused, and `user.interrupt` fails because no turn is there to halt. What remains are messages (`user.message`) and outcome definitions (`user.define_outcome`). Those two types, up to a total of 50 events, are what the `initial_events` field of the create request accepts.